**How to go from setup to a first answer with Windsor.ai for Web Analytics**

Windsor.ai for Web Analytics is a Claude marketplace plugin for asking Claude about website and organic search traffic through Windsor.ai. Its listing is at claude.com/marketplace/plugins/windsor-ai-for-web-analytics.

1. **Add the plugin.** The listing page has an "Add to Claude" link.
2. **Sign in.** The `web-analytics-get-started` skill covers signing in to the Windsor.ai web analytics MCP (Model Context Protocol) server.
3. **Connect the data.** The same skill connects sources such as Google Analytics 4 and Google Search Console, and it also reconnects them.
4. **Ask a broad question.** The `web-analytics-insights` skill reports, ranks, compares and trends website and search performance across the data sources.
5. **Run a focused command.** `/page-speed-check` pulls Core Web Vitals and the performance score for the site's top landing pages from PageSpeed Insights. When sessions or organic clicks have fallen, `/find-traffic-drop` identifies the channel, source or landing page behind the decline.

A business with a Google Business Profile can also turn to the `google-business-profile` skill. It answers questions about a location's views, clicks, calls, direction requests and search keywords, and it covers reviews and ratings along with local posts and photos. This skill goes beyond reading data: its scope includes confirmed changes, such as publishing or updating.